A cache miss in Claude prompt caching bills the entire prefix at the cache write price instead of the read price, on both the 5-minute and the 1-hour duration. The write price is 1.25x the input price for a 5-minute entry and 2x for a 1-hour entry. Expiry causes such a miss, and a keep-alive request (a `max_tokens: 0` replay meant to refresh the cache) gets no exemption: once the entry is gone, whichever request comes next writes the prefix again at the write price.